**Q: I ran the standalone Claude Science app on our lab server with a custom data folder. What do I do before asking Claude Code to export my chats?**

Fully quit the app first. On a server, that means running:

```bash
claude-science stop
```

On a computer, quit the app itself, because closing its window isn't enough. Then start Claude Code on the same computer or server where you used the app, since that is where the chats are stored.

Your custom folder matters too. If you started the app with `--data-dir` or `--config`, add your data folder's path to the export prompt that you paste into Claude Code. Use this route only if you can't add the chats to Claude at claude.ai/move-claude-science and you're allowed to use Claude Code with them.